An ad agency's headline-testing harness sends one request template to many models. The template caps reasoning at a fixed token count and sets randomness values. Before adding three more models, the developer checks which fields each one will take.

The cap is `budget_tokens`, the manual thinking budget, and it is removed on all three: Claude Opus 4.7, Claude Opus 4.8 and Claude Sonnet 5.

The randomness values are sampling parameters, and the rules vary:

- **Claude Opus 4.7 and Claude Opus 4.8** are adaptive-thinking-only and remove sampling parameters.
- **Claude Sonnet 5** rejects non-default sampling parameters. On API version `2026-10-21`, it rejects any value, defaults included.

The simplest template for these models drops `budget_tokens` and every sampling parameter and relies on adaptive thinking, which Sonnet 5 runs when `thinking` is omitted.